**The `item_id` path parameter of Get Review Item**

`item_id` is the string path parameter of `GET /v1/compliance/review/items/{item_id}`, the beta Compliance API endpoint of the Claude API that fetches a message Anthropic flagged for review. It identifies the item to retrieve. For a message, the value is the message's ID, such as `msg_...`, either as the client received it or as a review case lists it.

```bash
curl https://api.anthropic.com/v1/compliance/review/items/$ITEM_ID \
    -H 'anthropic-version: 2026-10-21' \
    -H "Authorization: Bearer $ANTHROPIC_API_KEY"
```